**Q: I came across a "GL Reconciler" folder in Anthropic's financial-services repo. What does that agent actually do?**

It is a managed-agent template for reconciling two sets of books. The template lives in `managed-agent-cookbooks/gl-reconciler` in the GitHub repository anthropics/financial-services. Given a trade date and a set of asset classes, the GL Reconciler finds breaks between the general ledger (GL) and the subledger, meaning places where the two disagree. It then traces the root cause of those breaks and produces an exception report. That report is prepared for controller sign-off, so the output of a run is a document for a controller to review and approve.